The `access_type` field, set when creating a user profile (an end customer's registration) on the Claude API, distinguishes resale from product use. Its value `"passthrough"` marks a customer that buys API access from you. The default, `application`, marks a customer that uses your product, and for that case the field is simply omitted. A reseller registering a buyer with the Python SDK:

```python
profile = client.user_profiles.create(
    name="Example Corp",
    access_type="passthrough",
)
```